**We already have terminal login working. Do I need to register a second app in our identity provider for the console on our self-hosted Claude Managed Agents server?**

A second application isn't needed. The console on your server signs people in through the one you already registered for terminal login, the flow in which developers run `cma-server-admin login` and then use the `ant` CLI under their own identity. That is the native ("public") application with no client secret, added to your issuer entry under `auth.issuers` through `login_client_id` and `login_scopes`.

Reusing the application doesn't complete the job, because console sign-in has further setup of its own to finish.